Archive Environment, `POST /v1/environments/{environment_id}/archive`, is an operation in the beta Environments API of the Claude platform. It archives the environment whose ID appears in the path. Once an environment is archived, it cannot be used to create new sessions. Archiving has its own endpoint, separate from the Delete Environment operation.

```
POST /v1/environments/{environment_id}/archive
```